**The doc that the example /nda-first-review skill produces**

`/nda-first-review`, an example Claude skill for reviewing an inbound NDA against a team playbook, creates its review as a doc. The doc starts with a recommendation, lists what needs a lawyer's decision, and ends with sources and assumptions. The skill's last step also sets a limit on its actions: it does not send, sign, or forward anything.